With Bash sandboxing on, one Claude Code permission mode hands approval of unsandboxed commands to a classifier, except for the actions no mode auto-approves: `auto`. The classifier there can also consider network access. When a command needs a host outside your allowed list, Claude can declare it up front so that the host and the command are reviewed together, while undeclared hosts can be blocked. Claude makes that declaration in the command's `allowed_domains` parameter.